Window cleaners lose a day's work to rain, so a dispatch script written in Python asks Claude to check conditions first. The script needs the temperature unit to be one of two exact words and wants no extra fields in the arguments.

Strict tool use handles this. In the Anthropic Python SDK, the tool goes in the `tools` list of `client.messages.create(...)` with `"strict": True`:

```python
client = anthropic.Anthropic()

response = client.messages.create(
    model="claude-opus-5-6",
    max_tokens=1024,
    messages=[{"role": "user", "content": "What's the weather like in San Francisco?"}],
    tools=[{
        "name": "get_weather",
        "description": "Get the current weather in a given location",
        "strict": True,
        "input_schema": {
            "type": "object",
            "properties": {
                "location": {"type": "string"},
                "unit": {"type": "string", "enum": ["celsius", "fahrenheit"]},
            },
            "required": ["location"],
            "additionalProperties": False,
        },
    }],
)
print(response.content)
```

The `enum` lists the allowed units. When the stop reason is `tool_use`, the call's `input` strictly follows this `input_schema`.